**Q: An AI-run job interview can go on for a long while. How did Braintrust deal with that much conversation?**

Braintrust, an AI-powered recruiting platform, relied on Claude's 200,000-token context window, meaning the amount of text the model can take in when producing a response. Anthropic's case study says the window was invaluable for lengthy interactions. Emma Teng, Braintrust's Head of AI and Data, explained: "This is very helpful for a 30 or 60 minute interview. We need to pass a lot of information to the model to produce the next response. This longer context window helped our implementation."